`end_turn`, `retries_exhausted`, `budget_reached` and `requires_action` are the `stop_reason.type` values on a Claude Managed Agents `session.status_idle` event.

| Value | Meaning |
|---|---|
| `end_turn` | Normal completion |
| `retries_exhausted` | Terminal failure |
| `budget_reached` | Pause at the session's spend cap |
| `requires_action` | Wait for a client-side event |

Only `requires_action` keeps the client in its stream loop. A `budget_reached` pause is not terminal, but only changing or removing the session's `budget` resumes it.